`assetPath` and `webEndpoint` are the `client.init()` options that direct Component View, the embeddable option of the Zoom Meeting SDK for Web, to Zoom for Government (ZFG) endpoints. The client is first created with `ZoomMtgEmbedded.createClient()`. In the Zoom plugin from Anthropic's knowledge-work-plugins repository, `assetPath` is `'https://source.zoomgov.com/{VERSION}/lib/av'` and `webEndpoint` is `'www.zoomgov.com'`.

```javascript
const client = ZoomMtgEmbedded.createClient();
client.init({
  assetPath: 'https://source.zoomgov.com/{VERSION}/lib/av',
  webEndpoint: 'www.zoomgov.com'
});
```